**New to this. When people say Claude Opus 5.5 and Claude Fable 5.1 got cheaper, which part of the bill are they talking about?**

Look at cache reads first. With prompt caching, a request that repeats earlier prompt content is billed for that content as a cache read, at a price that differs by model. Claude Opus 5.5 has lower token prices than Claude Opus 5, and the cache-read price dropped the most. Claude Fable 5.1 follows a similar pattern: in Anthropic's upgrade measurements on its SWE-bench Pro subset, most of that model's saving came from its lower cache-read price. Those runs were priced with each request's prior prompt as a cache read, so a workload needs prompt caching turned on to benefit from that particular price.